**Building, Narrowing and Watching: Three Grasp Skills Compared**

The Grasp plugin for Claude lists six skills for deal work: company-lookup, competitive-mapping, creating-tables, finding-contacts, monitoring and screening-and-shortlisting. Three of them are compared here by what they act on and what they do.

| Skill | Acts on | What it does |
|---|---|---|
| creating-tables | A long list or source universe | Finds, builds, generates, sources, maps or imports it |
| screening-and-shortlisting | Grasp tables or universes | Screens them into qualified, prioritized, ranked or top-N outputs |
| monitoring | Grasp company monitors and monitored values | Covers what is watched and what changed, summarizes updates, and starts or stops a recurring monitor |

The first two skills cover nearly the same kinds of entry. A universe made with creating-tables can consist of companies, targets, peers, competitors, buyers, acquirers, investors or M&A/deal transactions. Screening-and-shortlisting works across companies, buyers, targets, peers, competitors, acquirers, investors or deals. They differ in direction: creating-tables produces or imports the long list, and screening-and-shortlisting reduces or orders a table or universe. A user who wants to source a list of peers needs the first, and a user who wants those peers ranked needs the second.

Monitoring differs from both because it deals with time. A question about change can be framed as what has changed since a particular date or as what changed during a period, and the skill covers either form. A request for a summary of monitor updates also goes to monitoring.